# Architecture of the CDK stack in riv2025-long-horizon-coding-agent-demo

The GitHub repository anthropics/riv2025-long-horizon-coding-agent-demo was built for the AWS re:Invent 2025 demo. Its `infrastructure` directory holds AWS CDK code, which defines AWS resources as a deployable stack, for running the demo's Claude Code Agent. The repository is archived and no longer maintained, so the code serves as a reference and a starting point and is not a production-ready template.

The infrastructure README sorts the stack's resources into groups.

**Core resources.** An ECS Fargate cluster provides managed container orchestration. On it runs an ECS service that keeps one container always on (`desiredCount: 1`). An ECR repository stores the container images, and an EFS file system gives the agent persistent file storage.

**Backup.** AWS Backup takes a snapshot of the EFS file system every day and retains it for 35 days.

**Security.** The stack creates two IAM roles with least privilege, a task execution role and a task role. The Anthropic API key is kept in AWS Secrets Manager. For networking, the stack uses the existing default VPC together with security groups.

**Observability.** Container logs go to a CloudWatch log group whose retention period is configurable. CloudWatch alarms raise alerts on CPU and memory utilization, and Container Insights supplies detailed ECS metrics.

The repository's main README advises anyone adapting the code to review the IAM policies, the agent's command allowlist and the test-verification gates against their own threat model before deploying to an account that holds real workloads or data.